**Q: I approved a tool call from my client, and later it came back with an error. I thought interrupted calls were simply retried. Using self-hosted Claude Managed Agents on Docker Compose.**

They are rerun only when your client didn't approve them. On Docker Compose and Kubernetes, a sandbox stops after about 1 hour and the turn continues in a new one. The tool call that was cut off runs again from the start, except that a call your client approved returns an error.

Plan long turns around both outcomes. Have the agent upload its work or run `git push` as it goes. Steer it away from commands that cause harm when run twice, such as one that appends the same records again, since a rerun begins from the first step.